`mcp_resource_to_content(resource)`, a client-side MCP helper in the Anthropic Python SDK, converts a Model Context Protocol (MCP) resource to a Claude API content block that can be included in a message. The other SDKs name it as follows:

- TypeScript: `mcpResourceToContent(resource)`
- C#: `BetaMcp.ResourceToContent(resource)`
- Go: `mcp.ResourceToBlock(resource)`
- Java: `BetaMcp.mcpResourceContents(resource)`
- PHP: `BetaMcp::resourceToContent($resource)`
- Ruby: `Anthropic::Mcp.resource_to_contents(resource)`